Tomasz maintains an MCP server that wraps a company mailbox. Clients will check it all day, and he needs to know what to send back, especially when no mail has come in.

SEP-3415 (Final, created 2026-10-05), the MCP Events extension, fixes the shape of the `events/poll` response:

```json
{
  "resultType": "complete",
  "events": [],
  "cursor": "historyId_99842",
  "truncated": false,
  "hasMore": false,
  "nextPollMs": 30000
}
```

When mail has arrived, each entry in `events` is an occurrence with `eventId`, `name`, `timestamp` and `data`. The `cursor` sits at the response level rather than on each occurrence. `truncated` signals skipped events, `hasMore` says whether further events are waiting, and `nextPollMs` recommends how long to wait. An empty `events` array simply means nothing happened. That is the common case, so Tomasz should make that path cheap to answer.